**Code review: a Python handler for Claude bash tool calls**

The pull request adds a handler for the bash tool (`bash_20250124`), a client tool on the Claude Messages API. Claude names a shell command in a `tool_use` block, and the application runs it and answers with a `tool_result` block. `start_session()` is the team's own helper for launching a bash process.

```python
def handle(command, tool_use_id):
    session = start_session()
    output = session.execute_command(command)
    return {"type": "tool_result", "tool_use_id": tool_use_id, "content": output}
```

**Comment 1: the shell is recreated on every call.** Session state for this tool lives on the client, and keeping the shell alive between turns is the application's job. As written, a `cd /tmp` is forgotten before the next command runs. Create the session once and pass it in.

**Comment 2: output is unbounded.** The API never shortens a tool result, and it rejects a request that is oversized. Results that fit still cost something, because stdout, stderr, error messages and large file contents all consume tokens beyond the tool definition. Cut the output before returning it:

```python
def truncate_output(output, max_lines=100):
    lines = output.split("\n")
    if len(lines) > max_lines:
        truncated = "\n".join(lines[:max_lines])
        return f"{truncated}\n\n... Output truncated ({len(lines)} total lines) ..."
    return output

def handle(session, command, tool_use_id):
    output = truncate_output(session.execute_command(command))
    return {"type": "tool_result", "tool_use_id": tool_use_id, "content": output}
```

**Comment 3: drop the TODO about sending Claude live output.** The bash tool has no streaming of command output. Claude sees what a command printed only when the `tool_result` arrives in the next request.

**Comment 4: no deadline.** A command that never finishes blocks the session. Add a timeout that kills the shell and its child processes, restarts the session, and returns the message with `is_error` set to `true`.